Configuring a single machine is one of two ways to deploy Claude Desktop for Claude for Government. An administrator installs the app on each device and types the bootstrap address, which tells the app where to reach Claude for Government, into the app's built-in configuration window. This option fits a check on a representative device ahead of a wider rollout, or the setup of a small group of devices. The user of a device configured this way can still sign in to claude.ai.